Queues build at a drive-through whenever its ordering assistant pauses before answering, and the developer, who deploys on Amazon Bedrock, is hunting for a speed switch. Claude Platform's option for quicker output is fast mode, but Bedrock doesn't have it, and neither does Claude Platform on AWS. It is available on the first-party Claude API, Vertex AI and Microsoft Foundry.

Choosing a new home also means checking the model. Claude Opus 5.6 has no fast mode unless the Fast Mode docs page lists it. Vertex AI is narrow: only Claude Fable 5.2 and Claude Mythos 5.2 have fast mode there, joined by Claude Opus 5.6 if the Fast Mode page lists it for Vertex AI. A move to Vertex AI with Claude Opus 5.5 therefore wouldn't unlock it, while the first-party Claude API offers it for that model.